Joel Hron, CTO at Thomson Reuters, pointed to Anthropic's values when explaining the company's choice of Claude. In Anthropic's case study he said, "What drew me to Anthropic early on was their stance on safety and ethics—that really aligned with our core ideologies." The case study lists this focus on safety first among the three factors behind Thomson Reuters' deployment of Claude in Amazon Bedrock.